**Could automatic retries leave me with two copies of the same agent?**

*I'm provisioning agents from a Go service with `client.Beta.Agents.New()`. Since the Anthropic Go SDK retries failed calls on its own, should I worry about duplicates?*

The SDK's own retries won't cause that. For some create methods, the beta `client.Beta.Agents.New()` among them, the Anthropic Go SDK retries in just two situations. The first is a 429 Too Many Requests response from the Claude API. The second is a failure to connect, where the request never left your machine. What these cases share is that the API hasn't processed the request, so sending it again cannot produce a second resource. Most other methods, such as `client.Messages.New()`, are retried for a wider set of errors.